Jobs at a 3D-printing shop are queued by an agent on Claude Opus 5.6 through a strict tool, one whose arguments must match a schema. One morning a reply ends with `stop_reason` set to `"schema_enforcement_failed"`, and the operator wonders whether to start the print anyway.

Don't. On models later than Claude 5.5, a response that doesn't match your schema, which is rare, can stop this way, or with an `error` event if a stream already sent part of a strict tool call. None of its tool calls should run.

The agent uses a message thread, the Claude API beta (header `message-threads-2026-08-12`) that stores the conversation. Don't continue it, even if the API stored the response. Send a new request with `"thread": {"type": "create"}`, `system`, and `tools`, leaving that response out and ending with your last message.